An interior stylist, Noor, spends evenings rebuilding the same offer document for each new client, adjusting prices and recalculating tax. She wants help with the drafting but insists on reading everything before a client sees it.

With the Bonsai plugin connected, Claude drafts proposals, contracts and quotes from her own templates, with pricing and taxes included. The last step stays with her: she reviews the document and sends it from Bonsai. Bonsai describes the outcome as "A client-ready document in minutes." To begin, Noor asks in everyday language; Bonsai's sample request is "Draft a web design proposal for Acme," and she would swap in her own service and client. She then opens the draft in Bonsai, checks the figures and sends it.